**My provisioning script loads 25 environment variables into a single vault. I read that the limit of 20 is only about MCP logins, right?**

That's mistaken. A vault, the credential store in Claude Managed Agents (beta), holds a maximum of 20 credentials, and the constraint covers all credential types. Environment-variable credentials count toward it just as MCP credentials do, so 25 entries exceed the cap by five whatever their mix. Divide them between two vaults, and list the vaults a session needs in `vault_ids`. That field can be set only when the session is created, since session update rejects it. It's also worth checking whether each task needs all 25 secrets, because the agent can do anything that the keys it's given allow.